Darius books appointments through a property company's chat assistant, which the company built on Anthropic's Commercial Services. Curious about what happens to the details he typed in, he opens Anthropic's Privacy Policy and starts searching for his situation.

He is reading the wrong document. Anthropic's Privacy Policy does not apply where Anthropic acts as a data processor, meaning it processes personal data on behalf of a commercial customer using Anthropic's Commercial Services. In those cases the commercial customer is the controller. Here the property company is that customer, so Darius should review the property company's own policies to learn how it handles his personal data. The case differs from a consumer product such as Claude Free, Pro or Max, where Anthropic's Privacy Policy explains a user's rights regarding personal data, including training activities.